A designer at a tide and swell forecasting service is drafting the stop that newcomers see between Claude and sign-in. The draft shows a wave photo, three buttons and no product name.

What the designer is building is the optional Continue with Claude page, part of signing in with Claude (beta) for connectors. A server can show it when Claude's request carries `idp_hint=claude` and the developer wants people to see the site before Claude's approval page. The draft needs two corrections. The page has one button, and its label uses any of the allowed phrases for the Claude sign-in button. The page also names the forecasting product, because visitors might arrive from a plugin, a bundle of connectors and tools, that the service didn't publish. Services that skip this page redirect directly to Claude's approval page.